When an existing integration fetches an MCP tunnel certificate from the Claude Admin API, it passes the beta value `mcp-tunnels-2026-05-19` in a header typed as an array of `AnthropicBeta` values, named `anthropic-beta`. It may also send a version string such as `2026-10-21` in `anthropic-version`, which is optional. These are the headers accepted by Get Tunnel Certificate, which is deprecated, superseded by `/v1/tunnels` on the Claude API, and set for removal after a migration window.